**Decision guide: scopes for setting up people and routing in Zoom Contact Center**

An app that configures Zoom Contact Center can find its classic OAuth scope, the named permission associated with an API, by starting from the object it touches. The mappings below follow the classic scopes reference in the oauth skill of the Zoom plugin for Claude (anthropics/knowledge-work-plugins).

*If the app only inspects teams,* look at `contact_center_team:read:admin`. It is associated with Get a team, List teams, List team's parent teams, List a team's child teams, List team supervisors and List team agents.

*If the app changes teams or their membership,* the matching scope is `contact_center_team:write:admin`. Creating, updating, moving and deleting a team fall under it, as do assigning and unassigning team supervisors and team agents.

*If the app works with user templates,* the choice depends on direction. Get a user template belongs to `contact_center_user_template:read:admin`. Create, Update and Delete a user template belong to `contact_center_user_template:write:admin`.

*If the app edits routing profiles,* one scope handles two kinds. `contact_center_routing_profile:write:admin` is described as "Edit agent routing profile", and its APIs create, update and delete consumer routing profiles as well as agent routing profiles.

*If the app modifies flows,* the scope is `contact_center_flow:write:admin`. Its six APIs are Edit a flow, Import a flow, Publish a flow, Delete a flow, Add flow entry points and Remove flow entry points.

An app that creates a team, assigns agents to it and then publishes a flow touches two of these entries: `contact_center_team:write:admin` for the first two steps and `contact_center_flow:write:admin` for the last.